**`SessionMode`, `PromptHint` and `AgentRow` render sites**

`SessionMode` and `PromptHint` are render sites for Claude Code mods, extension points that appear as `e.component` values in a `ui.render` hook. Both render on Terminal and Desktop. `AgentRow` renders in the Terminal and in the Focus view of VS Code, and it requires v2.1.326 or later of Claude Code or of the VS Code extension.